**Q: Two teams here report TTFT for the same Claude API feature, and the numbers are seconds apart. Who's right?**

Possibly both, because "TTFT" (time to first token) gets used in two ways. In one sense it means the first token of any kind, including a thinking token. Many people instead use it for the first output after thinking, which is more precisely called time to first visible output: the first text or the start of a tool call. When the model thinks first, the second figure can be many seconds later than the first.

Look at each team's code or logs to find where the timer stops. A timer that stops on any first token gives TTFT in the first sense. One that waits for text or a tool call gives time to first visible output.